**Decision Guide: Does Enterpret for Claude Match a Team's Feedback Work?**

Three checks help a team compare its needs with what Enterpret's listing in the Claude marketplace describes.

**Check 1: Where does the feedback live?** Enterpret, by its listing's account, brings together feedback from 50+ sources. Those named are Zendesk, Intercom, Salesforce, Gong, the App Store, Google Play, G2 and Qualtrics. A team whose systems appear in that list has a stated match. The list ends with "and more," so a system missing from these eight may or may not be among the 50+.

**Check 2: What does the team want to learn?** The listing names the following uses:

| If the team needs to... | The listed use is... |
|---|---|
| know what customers dislike or ask for most | finding top complaints and feature requests |
| understand lost customers and Net Promoter Score results | uncovering churn reasons and NPS drivers |
| follow customer feeling over time | tracking sentiment trends |
| assess the response to a release | measuring feedback after a product launch |
| support a product requirements document or plan | pulling customer evidence for PRDs and roadmap prioritization |

**Check 3: What does the integration add to Claude?** It provides eight tools, in the order listed: `get_organization_details`, `get_graph_schema`, `run_graph_query`, `search_graph_values`, `get_query_examples`, `search_graph_fields`, `find_user_quote` and `resolve_taxonomy_scope`. A team reviewing the integration before adding it can treat these eight names as the listed tool set.